Noor is auditing an old client library and finds a comment pointing to a proposal number, 2164, with no explanation. She wants to know what it decided and whether she can build against its text.

The number refers to SEP-2164, "Standardize Resource Not Found Error Code", a Model Context Protocol (MCP) proposal on the Standards Track, created on 2026-01-28. It standardizes the error that an MCP server sends for a missing resource on JSON-RPC code `-32602`, named Invalid Params.

Its status is Final, which means it is kept as a historical record of the design as accepted. Protocol changes made after finalization do not appear in it. Noor can read SEP-2164 to learn why `-32602` was chosen, but she should take her requirements from the current MCP specification and its changelog, which are authoritative.